**I want to give our research group an extra model and an extra MCP server that nobody else gets. A permission policy should be able to add those, right?**

Not in general. In the Enterprise Admin Console for Claude Desktop 3P, a permission policy holds one group's settings, and it can narrow the organization-wide model list and the organization-wide managed MCP servers list. It can't add to either one.

Models have one alternative: a policy with its own connection, set through **Edit** next to **Inference provider**, has its own model list. For the MCP server, a policy can only select from what the organization-wide list already contains.